Until someone allows it, Claude does not answer in Slack channels shared with another organization, because the option ships turned off. Anthropic names two roles that can enable it: an Owner or a Claude Tag admin. The option belongs to Claude Tag's beta support for Slack Connect channels, the term for these cross-organization channels, and it arrived with the release of October 14, 2026.